**Q: I just started using the enterprise-search plugin from Anthropic's knowledge-work-plugins repository. How should I phrase things so that its `search` skill kicks in?**

Ask the way you would ask a colleague. The skill's description lists three trigger phrases: "find that doc about...", "what did we decide on..." and "where was the conversation about...". It is also meant to trigger more generally when you are looking for a decision, a document or a discussion that could live in chat, email, cloud storage or a project tracker. The plugin's README gives an example of the second phrase in a close variant: "What did we decide about the API redesign?" You do not need to know which tool holds the answer, because the skill searches all connected sources in one query.